**Q: Can I manage my saved MCP Inspector servers from the command line, or does every CLI run have to connect to a server?**

You can manage them without connecting. Most MCP Inspector CLI runs connect to a server, invoke the one request named with `--method`, print the result, and exit. Three methods work differently: `servers/add`, `servers/edit`, and `servers/remove` write the Inspector's server catalog (its list of saved server entries) and connect to nothing.

```bash
mcp-inspector --cli node build/index.js --method servers/add --server my-server
mcp-inspector --cli --method servers/edit --server my-server --rename my-renamed-server
mcp-inspector --cli --method servers/remove --server my-renamed-server
```

These methods write only the writable catalog, selected by `--catalog`, `MCP_CATALOG_PATH`, or the default. Passing `--config` with them is refused.